Priya maintains a large monorepo and hands a dependency audit to a helper agent in Claude Code. The audit means reading hundreds of files, and she worries that the helper will fill up partway through, so she has been splitting the job into small pieces by hand.

Claude Code subagents, the specialized assistants that each run in their own context window, support automatic compaction. Compaction triggers as the subagent's own context approaches the auto-compact window. The trigger is the size of that subagent's context, so Priya's long audit gets compacted when the auditing subagent itself nears the window.

If she already uses the `CLAUDE_AUTOCOMPACT_PCT_OVERRIDE` environment variable, it covers more than her main conversation, because Claude Code applies it to subagents as well. She should expect her auditing subagent to follow that override whenever the override is in effect.